Graham, treasurer of an amateur rowing club, asked Claude how to split boat repair costs among members and got a figure he didn't expect. Before presenting it to the committee, he wants to know how Claude got there. He has been typing follow-up questions to reconstruct the logic.

With thinking enabled in the Claude app, there is a more direct place to look. Thinking is the feature in which Claude works through a problem before responding. While it runs, a "Thinking" indicator with a timer shows how long Claude has been processing. An expandable "Thinking" section also appears above Claude's response. When Graham clicks that section, he sees a summary of Claude's thought process and its problem-solving approach. Reviewing it can be valuable for verifying how Claude arrived at its conclusion about the cost split.